**Q: If a model has no thinking support, I assume the `disabled` thinking type shows false in Terraform's `anthropic_models`, since there's nothing to disable?**

No, it is the reverse. In the Anthropic Terraform provider, `items.capabilities.thinking.types.disabled` is true on a model that does not support thinking. The attribute reports whether the model accepts thinking with type 'disabled', meaning thinking turned off, and it is false exactly when a request that sends 'disabled' gets a 400 from that model.

A true value has a limit as well: a request sending 'disabled' can still be rejected for another reason, such as an effort level the model does not allow with thinking off. To learn whether a model supports thinking in the first place, read `items.capabilities.thinking.supported` instead.